Rafael inherited a C# integration that still passes an old beta value on its customer profile calls. After upgrading, the responses didn't match the SDK's types, and he couldn't get at the new attestation field that he had upgraded for.

Both symptoms trace to beta values on the beta user profiles resource. As of version 13.18.0 of the Anthropic C# SDK (2026-12-07), passing `user-profiles-2026-08-18` or `user-profiles-2026-09-04` returned that older format, which the SDK's types do not describe. Rafael should drop those values.

Reading or writing `policy_attestations` required a different beta value, `platform-efs-attestation-2026-11-05`, which he passes himself on those calls. Each value in `policy_attestations` is an object, or null to withdraw it. The eligibility list methods (list, retrieve and download) send that beta value themselves, so he adds nothing there.